When a browser task needs a key kept down for a while instead of simply pressed, the beta Messages API for Claude provides an action that holds the key or chord for a duration before letting go. No separate notation is needed: the key names and "+" chord syntax carry over from the toolset's `key` action. The action is called `hold_key`, and `BetaBrowserHoldKeyInput` describes its input.